**Shared branches and busy worktrees in Claude Code**

Some git commands can rewrite branches that a worktree shares with the user's checkout. From Claude Code 2.1.326, a subagent isolated in a worktree refuses some such commands in Bash, whatever the repository, while sessions carry on unaffected. The release also addressed removing a worktree in which a background subagent or shell command may still be running. Removal is refused in that state unless Claude passes `discard_changes` to `ExitWorktree`.